# Briefing: reading External Storage status in Terraform

**Subject.** The `status` attribute on items returned by `anthropic_beta_external_storages`, a data source in the Anthropic Terraform provider (public beta) that lists External Storage entries.

**Structure.** `status` is read-only and contains four nested blocks, named `active`, `available`, `draining` and `pending_configuration`.

**Check results.** Three of the four blocks, `active`, `available` and `draining`, share a pair of fields. `healthy` is a Boolean saying whether the bucket passed its latest recorded check, and `last_checked_at` gives the time that check ran, in RFC 3339. The schema lists no attributes under `pending_configuration`.

**Warning on `healthy`.** The value reflects the latest recorded check only. It can stay `true` after the bucket stops working, so Anthropic's documentation says not to use it for monitoring.

**Removal.** The `draining` block has a third field, the Boolean `removal_started`. It is true once a delete has started removing the storage. That removal can't be undone, and the storage can no longer be attached. Another delete finishes the removal.

**A related attribute.** `setup_template_version` sits beside `status` on the same item and is tied to activation. It holds the version of Anthropic's setup template whose IAM role names the storage was found to use when it was activated. If no version was recorded, the attribute is null. Storage that isn't activated yet is one such case, and storage that isn't on S3 is another, so a null value does not by itself show which case applies.